Sofia's agent files tickets through an MCP (Model Context Protocol) server. She has been pairing calls with their outputs by position in the log, and she wants a proper link plus a failure flag.

In Managed Agents sessions on Amazon Bedrock (beta), the `agent.mcp_tool_result` event supplies both. It holds the result of an MCP tool execution. Its `mcp_tool_use_id` is the id of the matching `agent.mcp_tool_use` event, `is_error` says whether the execution resulted in an error, and `content` holds text, image, document or search result blocks. While the result is queued, `processed_at` is null.

This Python works on a parsed List Events response:

```python
results = {
    e["mcp_tool_use_id"]: e
    for e in response["data"]
    if e["type"] == "agent.mcp_tool_result"
}
failed = [call_id for call_id, e in results.items() if e["is_error"]]
```